**Two unlinked accounts, one transcript**

Account A runs several turns on Claude Sonnet 5.5, then account B, which is not linked to A, replays the transcript with its `thinking` blocks included. B receives a normal successful response, but the model answered without A's reasoning, because Claude Sonnet 5.5 blocks are usable only by the producing account or a linked one. B hears nothing about it unless it sends the preserved-thinking beta header. With that header, the Claude API and Google Cloud Vertex AI list each lost block as a `thinking_dropped` entry whose reason is `organization_binding_mismatch`.